**I uploaded a skill to Claude Desktop at work and the file now has different line endings. Did the app edit it?**

Probably yes. In Claude Desktop on third-party (3P) deployments, an administrator can turn on skill scanning, where a model reviews the skills and plugins that users add. When a skill or plugin gets a **Pass** or **Caution** result, Claude Desktop changes some characters in its text files. For example, Windows line endings become Unix line endings, curly quotes and no-break spaces are replaced, and most invisible and control characters are removed. Neither you nor your administrator gets a notice about these edits. The app also doesn't keep a copy of the original files, so hold on to your own copy of anything you upload.